Every team has its own place for decisions, its own review structure, and a format its members read fastest. A Claude Cowork user can describe those three things and ask Claude to adapt the Legal plugin's `/brief` skill to them. After a walk through the team's document store and templates, Claude rewrites the skill and displays it as a file card. The button that adds the tailored version to the user's account is **Save plugin**.